A reconciliation team lead has a test set ready and a written method from his best people, but Claude cannot yet reach the systems where the records are kept, and nobody has been told who looks after what. Anthropic's guide "The AI investment firm" covers this point with the step "Connect the systems and name the owners." It recommends giving Claude access to the systems the chosen process touches. It also recommends naming an owner for three things: the skill, which is the written method; the eval, which is the test built from real work; and the results. The team lead lists the systems that reconciliation touches, arranges that access and assigns the owners. The guide's following step is to move up a stage when the evals say so.